**Can a Claude Code skill run in a sub-agent, and can I say which kind of agent runs it?**

Both became possible in Claude Code 2.1.0, released January 7, 2026. That version added support for running skills and slash commands in a forked sub-agent context. You request it in the skill's frontmatter, the block of settings at the top of the skill file:

```yaml
context: fork
```

The same release added a separate `agent` field in skills, which specifies the agent type used for execution. The two settings answer your two questions: `context: fork` asks for the forked sub-agent context, and `agent` names the type of agent that executes the skill.